**Continuing partial output on a model that disallows prefill**

On Claude models that don't support prefill, a Messages API request whose last message is a partial `assistant` response returns a 400 error. One exception exists in the beta Messages API for retries after a refusal: the retry that appends the refused request's partial output as a single `assistant` message is permitted that one prefill. The permission comes from the code found in the refusal's `stop_details` and passed on the retry as `fallback_credit_token`.